When you debug an MCP (Model Context Protocol) server in Claude Code, or work out what belongs in version control, the server's scope tells you where its definition is on disk. A server available to everyone who clones the repository has `project` scope and lives in the project root, in `.mcp.json`. A server that only you use across all projects has `user` scope and appears under the top-level `mcpServers` key of `~/.claude.json`. A server limited to you and one project has `local` scope and appears in that same `~/.claude.json`, under the project's own entry. Neither file has to be edited directly.